**Recognizing that Claude's code is waiting on the client**

Execution pauses at the moment Claude's code calls one of the client's tools, and the Claude API returns a response before the script has finished. In programmatic tool calling (code execution version `code_execution_20260120` or later), that response has three parts to read. The Python code is in `input.code` of a `server_tool_use` block named `code_execution`. The requested call is a `tool_use` block, tied to the code block through `caller.tool_id`. The sandbox is described by a `container` object with `id` and `expires_at`. The signal that a result is owed is this field:

```json
"stop_reason": "tool_use"
```